**A text file under 1 MB can still trigger a buffer error**

Keeping text files below a megabyte doesn't guarantee that a Python Claude Agent SDK run stays within its message limit. How much of the file is being changed matters too, so a file well under 1 MB can yield a message longer than the default 1,048,576 characters. The messages in question come from the Edit and Write tools. The failure appears as `CLIJSONDecodeError`, and the option that sets the limit is `max_buffer_size` in `ClaudeAgentOptions`.